**I'm going through what the Melon plugin for Claude exposes. I believe it has six tools for looking up details on things like artists and playlists. Is that count correct?**

Yes, six is right. The Melon plugin's listing in the Claude marketplace shows these tools with the `detail_` prefix:

- `detail_get_playlist_songs`
- `detail_get_content`
- `detail_get_artist_songs`
- `detail_get_artist_albums`
- `detail_get_musicstory`
- `detail_get_content_detail_url`

Two of the names refer to artists (`detail_get_artist_songs` and `detail_get_artist_albums`), and one refers to playlists (`detail_get_playlist_songs`). The group fits one of the features that the listing describes, browsing detailed information about artists, albums, and tracks. Melon's listing also says that the service is currently available in Korean only.